**I tried adding a three-letter shortcut to `vimInsertModeRemaps` in Claude Code, plus one that maps to a different key. Neither works. Is my syntax wrong?**

The syntax may be fine, but neither entry is supported. `vimInsertModeRemaps`, the Claude Code setting that remaps INSERT-mode key sequences in vim editor mode, accepts one shape of entry. Each key in the object has to be exactly two printable characters that you type one after the other, and the only target it supports is `"<Esc>"`. Claude Code ignores any other entry, which covers both your three-letter sequence and your alternative target. This one is valid:

```json
{
  "vimInsertModeRemaps": {
    "jj": "<Esc>"
  }
}
```

Check as well that `editorMode` is `"vim"`, because the remaps do nothing otherwise.